**There's an RSA 3072 key sitting unused in our vault. How would I prepare it for Claude's customer-managed encryption instead of making a new one?**

RSA at 3072 bits or larger is a supported type for customer-managed encryption keys (CMEK), although Anthropic strongly recommends 256-bit AES for new keys. In place of the create command, run this in the Azure CLI or Cloud Shell:

```bash
az keyvault key set-attributes \
  --vault-name <your-vault-name> \
  --name <your-key-name> \
  --ops wrapKey unwrapKey \
  --tags anthropic-org-<ORGANIZATION_UUID>=true
```

Use your Anthropic organization ID in lowercase. The command restricts the key to `wrapKey` and `unwrapKey` and replaces the current version's tags, so add any you want to keep. It doesn't grant access. You still create Anthropic's service principal and assign it **Key Vault Crypto Service Encryption User** on the key.